An update request that tries to give an existing Claude Managed Agents session new credentials by naming vaults gets rejected. Vaults, the source of auto-refreshing MCP credentials and of `environment_variable` secrets substituted at egress, have to be chosen when the session is made. Their `vlt_*` IDs belong in `vault_ids`, an optional array on the create call, shown with the TypeScript SDK:

```ts
const session = await client.beta.sessions.create({
  agent: agent.id,
  environment_id: environmentId,
  vault_ids: vaultIds, // array of vlt_* IDs
});
```